The Safety population, in the clinical-trial-protocol skill from Anthropic's anthropics/healthcare repository, is every participant who received at least one dose, or a partial dose, of study intervention. It is analyzed as-treated, meaning by the treatment actually received, and it is the primary population for all safety analyses. The Evaluable population is optional. It contains participants with valid baseline and post-baseline measurements for a specific endpoint, and the skill uses it for sensitivity analysis of that endpoint.